`question` is the `kind.type` of a Safety Notice that asks your organization something, and you answer it by contacting your Anthropic account team. Safety Notices are messages from Anthropic, listed by the Safety Cases API, a beta part of the Compliance API. The kind `response_requested` takes a different route. It is a request to respond, and the answer is a response to the Safety Case, the case about flagged messages that Anthropic sent your team.